**`event_attendance`, session `attendance` and `ticket_registration` in the Zoom Events API**

Three report paths in the Zoom Events API cover different things. `event_attendance` gets the event attendance (Live or Lobby) report. `sessions/{sessionId}/attendance` gets the attendance report for one session, so it needs a session ID as well as an event ID. `ticket_registration` gets the event registrations report. The partner-built Zoom plugin for Claude lists all three as GET operations in its Events reference.

```
GET /zoom_events/events/{eventId}/reports/event_attendance
GET /zoom_events/events/{eventId}/reports/sessions/{sessionId}/attendance
GET /zoom_events/events/{eventId}/reports/ticket_registration
```